# Decision guide: two "not available" errors in Claude Code on Microsoft Foundry

The Claude Code CLI can show two similar-sounding errors when it uses Microsoft Foundry, and they call for different actions. A deployment here is a named Claude model that you created in your Foundry resource. Read the end of the message to choose a path.

**The message reads `The model <model> is not available on your foundry deployment`.**

This can mean that Claude Code asked for a model name that matches none of the deployments in the resource. Compare the name in the message with your deployment names, then decide:

* If a deployment under another name already serves the model you want, set or pin your model to that existing name.
* If no suitable deployment exists, create the missing one.

Doing one of the two is enough.

**The message reads `The requested model is not available from any serving location permitted for this request`.**

Here the API is rejecting the request, and the remedy is to move to a deployment of an earlier model version. Make the change in the place where you set the model, or where you pinned it.

**Where pins live.** A pin is an environment variable whose value is a deployment name: `ANTHROPIC_DEFAULT_OPUS_MODEL`, `ANTHROPIC_DEFAULT_SONNET_MODEL` or `ANTHROPIC_DEFAULT_HAIKU_MODEL`. In PowerShell, a pin to a deployment named after its model ID looks like this:

```powershell
$env:ANTHROPIC_DEFAULT_OPUS_MODEL = "claude-opus-4-8"
```

For the first error, you correct this value so that it names a real deployment. For the second, you replace it with the name of a deployment that serves an earlier version.